A logistics company's architect, Mei, received the program files for a twenty-year-old freight application but none of the job scheduling or server configuration. She wonders whether those files matter for understanding how the application starts and which tables it touches.

They do. According to the modernize-preflight command in the code-modernization plugin for Claude Code, deployment and config descriptors are what reveal a legacy system's entry points and connect its code to its storage. Without them, both are guesswork. The command names these examples: JCL, CICS CSD, `web.xml` or route configs, and cron and scheduler definitions.

Check 4 of the command, Source completeness, looks for whichever of these fit the detected stack inside `legacy/$system`, the folder that holds or links to the legacy code. If Mei's copy lacks them, that row of the readiness report says so, and she can ask the operations team for the missing descriptors before mapping begins.